**Decision guide: stored or applied settings for a Claude Tag Slack workspace**

Get Slack Workspace (`GET /v1/organizations/claude_tag/slack_workspaces/{id}`) is a beta Claude API endpoint that returns one Slack workspace connected to Claude Tag and its settings. The optional boolean query parameter `include_inherited` decides what the `settings` object means. In the example response, that object has six members:

```json
"settings": {
  "enabled": true,
  "environment_id": "environment_id",
  "guest_policy": { "type": "allow" },
  "instructions": "instructions",
  "model": "model",
  "reply_mode": { "type": "automatic" }
}
```

**Which settings has this workspace set for itself?** Leave `include_inherited` out or pass `false`. The `settings` object then shows only what is stored on the workspace. Any setting that comes back null is not set there and is inherited, so the non-null members are the workspace's own choices.

**Which model or reply mode actually applies in this workspace?** Pass `include_inherited=true`. The values in `settings` then reflect the organization's Slack defaults as well, and each member of the `sources` object names the settings level that supplied a value.

**What can go wrong with the applied view?** When a settings level could not be read, a request with `include_inherited=true` fails with HTTP 503 and does not resolve against that level. A tool that relies on the applied view needs a path for this failure.

| Goal | Parameter | Content of `settings` |
|---|---|---|
| See what the workspace stores | omitted or `false` | Stored values; null means inherited |
| See what takes effect | `true` | Values after the organization's Slack defaults |